Memory stores in Managed Agents (beta) can be deleted or archived, and individual memories can be deleted, but a memory version allows neither action. Code that looks for a way to delete or archive a version will find no such method. What the SDK supplies for that resource instead is redaction: `client.beta.memory_stores.memory_versions.redact` in Python and TypeScript, or `client.Beta.MemoryStores.MemoryVersions.Redact` in Go.